**Q: I'm an org admin on Slack Enterprise Grid, and Claude is silent across the whole Grid. I went to our organization-level admin page to reinstall the app, but I can't find an install option there. Am I missing a permission?**

Your role is fine, since a Slack org owner or org admin can do this. The location is the problem: the install option appears only from inside a workspace, not on the organization-level admin page. To bring Claude Tag back:

1. Sign into one of the Grid's workspaces.
2. Open Claude for Slack at https://claude.com/claude-for-slack.
3. Select **Add to Slack** and choose **Install to entire organization**.

Install over the existing app without uninstalling it, which carries your settings over. Then mention `@Claude` to check for a reaction and a reply.